A window of at least 110 columns, fullscreen mode outside VS Code, and a git repository are what Claude Code needs before it will open a file next to the conversation on a click. With those in place, the user clicks a path in a tool row or a reply, and the file appears at the line that was named. Version 2.1.335 introduced this under the name click to view.